A technical writer is documenting a logistics company's assistant that wakes when a shipment update arrives, deals with it, and goes quiet again. She needs one word for each burst of activity and another for the record of what was said and done, and the engineers keep mixing them up.

Anthropic's guide "Building always-on agents" (November 13, 2026) separates the two. In an always-on agent, one that works indefinitely across many sessions, each period of work is a run: the agent receives an event, completes its task, and saves information about what happened, then goes back to sleep. A run works inside a session, which is the transcript of messages and tool calls. Her burst of activity is therefore the run, and the record is the session. An event that continues earlier work, such as a user's reply, resumes an existing session.